**I book summer events and I'd assumed the Viberate plugin for Claude handles festivals too, lineups included. Does it?**

It does. The Viberate music data plugin, listed in the Claude marketplace, has three festival tools: `get_festival_chart`, `get_festival_details` and `get_festival_lineup`. The last of these is the one named for lineups. Festivals are among the four subjects in the listing's summary, together with artists, tracks and charts, and `search_festivals` is one of the plugin's three search tools. One more tool to know by name is `get_reference_data`, which the plugin also includes; its name isn't tied to artists, tracks or festivals.